**Decision guide: does Arfiti Estonia match the job?**

The Claude plugin marketplace on claude.com carries a plugin named Arfiti Estonia. These questions compare a bookkeeping job with what the plugin's listing says it does.

*Is the work done in the Arfiti ERP, and is it Estonian?* The plugin is a country pack, made for one enterprise resource planning (ERP) system and one country. Its listing names the Arfiti ERP and Estonia, so both should describe the job.

*Does the job involve paying staff?* If so, the relevant feature is gross-to-net payroll, which works from gross pay through to net pay. The Estonian TSD declaration is covered as part of that payroll feature.

*Is the annual report the task?* Arfiti Estonia covers the annual report and uses XBRL (eXtensible Business Reporting Language, a structured format for financial reports) for the Estonian e-Business Register.

*Do the books for a whole year have to be put together?* For that case the pack provides a guided build of a full year's books. The listing presents it as an item of its own, next to the annual report.

As an example, an Estonian business on the Arfiti ERP that needs to assemble a full year of books, run payroll with a TSD declaration and prepare an XBRL annual report would find each of those three tasks named in the Arfiti Estonia listing.